**Q: Tool search found my `get_weather` tool, but the response stopped without any weather in it. I thought server-side meant Anthropic runs the whole thing. Did something break?**

Nothing broke. In the Claude API's tool search tool, the server-side part is the search, and running your discovered tool remains your application's job. Suppose `claude-opus-5-6` is asked about the weather in San Francisco while `get_weather` is marked `defer_loading: true`, so it loads on discovery. The model searches the catalog, finds `get_weather`, and calls it, and the response finishes with `stop_reason: "tool_use"`. From there, treat it like any ordinary tool call: execute `get_weather` in your own code and send the output back as a `tool_result`.